**Two routes for a freshly edited `AGENTS.md`**

A teammate edits `AGENTS.md` during a session, and the user wouldn't expect Claude to trust its contents. The Claude API application has two options, which also apply at first load. One is to mention the file without quoting it and tell Claude to read it with a tool. The other is to supply the tool exchange directly once the next user message is in place: first an `assistant` message containing a `tool_use` block, then a `user` message whose `tool_result` block carries the text. The second option is called writing the tool call yourself.